# Where session files live across a rollback to 0.16.x

A session in self-hosted Claude Managed Agents keeps its files in `/workspace`. On Docker Compose, those files are held in a session volume on disk. Releases 0.16.x and earlier don't mount session volumes, and that single difference explains what happens to files when a Compose deployment returns to such a release.

Files that existed before the rollback disappear from `/workspace`, because the volume that holds them is not mounted. They have not been erased. The volumes stay on disk, and an operator recovers the files by copying them out.

Files created after the rollback have the opposite problem. They are visible in `/workspace`, but no volume is mounted to hold them, so they last only until the sandbox in which the agent runs stops.

The next upgrade decides the fate of the unmounted volumes, and the outcome depends on the session:

| Session | Result of upgrading again |
| --- | --- |
| Archived, deleted, or lost in a database restore | The volume is deleted. |
| Any other session | Files return to `/workspace` as they were before the rollback. |

The first row requires action in advance: copy those volumes before upgrading. Turning off idle cleanup, the feature that removes the files of long-idle sessions, does not prevent the deletion.

Files that return through the second row face one more risk. Time spent with idle cleanup off counts as idle time, so reapplying the limit can remove the `/workspace` files of every session past it within minutes.